An instructional designer at a teaching center keeps a spreadsheet of outside courses, with columns for rights holder, license, and funding. One row is still blank: AI Fluency for students, the Claude Academy course that several faculty members have mentioned. He needs exact wording for each column.

The details are these. AI Fluency for students is copyright 2025 Rick Dakan, Joseph Feller, and Anthropic. It is released under the CC BY-NC-SA 4.0 license. Part of the support for the work came from the Higher Education Authority (Ireland), through the National Forum for the Enhancement of Teaching and Learning. He enters all three names as rights holders, records the license as CC BY-NC-SA 4.0, and marks the Higher Education Authority's support as partial, since the course was supported in part by that body.